Sharing Cowork plugins with others doesn't require a listing in the public catalog. Put the plugin packages in a repository on GitHub or GitHub Enterprise, or in a public repository on GitLab or Bitbucket. Those are the hosts that work when you add the repository on your own. Cowork then treats that Git repository as a marketplace, a place from which plugins are installed.